**I was under the impression that the effort setting only exists on the newest Claude models, so Opus 4.5 can't use it. Is that so?**

That impression is mistaken. Claude Opus 4.5, although deprecated, supports the effort parameter, and its default on the Claude API is `high`. Claude Fable 5.2 shares that `high` default, whereas Claude Opus 5.6, Claude Sonnet 5.6 and Claude Haiku 5.5 default to `medium`.

To tell whether some other model supports effort, look at its default effort value in the model comparison. A model listed without a value doesn't support the parameter. One practical consequence of these defaults is that a request with no effort set runs at `high` on Claude Opus 4.5 and at `medium` on Claude Opus 5.6.